Whether a printout really reflects the plan a run followed is worth testing, since the agent reproduces it from its context instead of retrieving a stored record. In the Claude Managed Agents beta, the check for a dynamic workflow uses phase names. Take the names in the agent's printed text, allow for names being cut at 64 characters in the event, and compare them with those in that same run's `workflow_run.created`.